`phone:master` is a classic Zoom OAuth scope whose API list includes call routing for sub accounts' Zoom Phone setups. For auto receptionists it has Add an auto receptionist, Update an auto receptionist, Get auto receptionist IVR, Update auto receptionist IVR and Delete a non-primary auto receptionist. It also covers shared line groups, call queue members and policies, group call pickup objects, call handling settings and directory backup routing rules, as the Zoom plugin in Anthropic's knowledge-work-plugins repository documents.